Two teams at a ticketing company both reach Claude through Amazon Bedrock. The refund-email team's notes mention `bedrock-mantle`, while the seat-map team's notes mention `bedrock-runtime`. A developer merging both features into one Java service assumes she needs two libraries.

One dependency covers both. With the Anthropic Java SDK, `com.anthropic:anthropic-java-bedrock` is installed alongside `anthropic-java` and offers two backends, the objects that tie a client to a cloud platform. `BedrockMantleBackend` serves the `bedrock-mantle` endpoint. `BedrockBackend` serves the `InvokeModel` API on the `bedrock-runtime` endpoint. Each is created with either `fromEnv()` or `builder()` and passed to `.backend()`:

```java
AnthropicClient mantleClient = AnthropicOkHttpClient.builder()
    .backend(BedrockMantleBackend.fromEnv())
    .build();

AnthropicClient runtimeClient = AnthropicOkHttpClient.builder()
    .backend(BedrockBackend.fromEnv())
    .build();
```

The endpoint that a feature is meant to call decides which class it gets.